**What `"status": "running"` tells the Claude API**

`"status": "running"` on a `tool_result` block declares that the call is in progress and accepts more results. On a model that supports async tools, sending it as the first result for an eligible custom tool call makes that call async:

```json
{
  "type": "tool_result",
  "tool_use_id": "toolu_01",
  "content": "Started job 12. The tests are still running.",
  "status": "running"
}
```

The field carries the meaning, and the wording of `content` doesn't. Remove `status` from this first result and it becomes a final result, after which the call accepts no late results.